**One RAG codebase, several clouds**

*We deploy the same Claude app for customers on AWS, Google Cloud and Microsoft, all through the Messages API. Before I commit to `search_result` blocks for source attribution, is there a platform where I'd need a fallback?*

Among the platforms listed for the feature, there isn't. Search results, the blocks that let Claude cite your content by source and title, are available through the Messages API with all models on:

- the Claude API
- Claude Platform on AWS
- Amazon Bedrock
- Amazon Bedrock (bedrock-runtime)
- Claude Models on Google Cloud (Anthropic managed)
- Claude Models on Google Cloud (Google managed)
- Microsoft Foundry

That uniform coverage applies to the Messages API specifically. Managed Agents support for these blocks is listed on just three of the seven platforms.